Reviewing a market-research agent before launch, a colleague asks the author a question: what happens if a permitted site name points at a machine on the internal network? The author checks the addresses Claude opens and filters requests in the browser code, and assumed that was enough.

With the browser toolset (beta, Anthropic Python and TypeScript SDKs), both layers leave a gap. The URL policy, the function that vets each `navigate` URL, does not see where a hostname resolves. Request interception in the driver, the code that operates the browser, cannot see every request the browser makes.

An egress policy, a set of outbound rules that the browser container's network enforces, covers both gaps. It should block link-local and private address ranges in IPv4 and IPv6 and allow connections only to the hosts the task needs. Setting it up is the deployment's job, since the SDK does not apply it.